**`task_budget` is advisory**

In the Claude Messages API, `task_budget` (beta, header `task-budgets-2026-03-13`) gives a supported model such as Claude Opus 5.6 a token allowance for its full agentic loop. It works as a soft hint, not a hard cap, and the API does not stop Claude when the number is reached. Claude Opus 5.6, like the other supported models, might occasionally go over the budget if it is in the middle of an action that would be more disruptive to interrupt than to complete.